**Re-running a Mac setup script can duplicate the `mnt` entry**

Repeating every step of a macOS setup for Claude Managed Agents self-hosted memory stores (beta) leaves `/etc/synthetic.conf` with the same line twice, since the step that defines `/mnt` appends each time it is executed. That step should happen a single time. It maps `mnt` to the directory containing `memory`, in two columns that must be separated by a tab. The `\t` in this command supplies it:

```bash
printf 'mnt\tSystem/Volumes/Data/mnt\n' | sudo tee -a /etc/synthetic.conf
```